**Before I flip on Resumable Messages for our Claude API integration, what in my refusal handler might break?**

Review two spots. A refusal is the response you get when a safety classifier declines a request, and Resumable Messages alters it in two ways.

First, `content` changes: the block that was interrupted is left out. Any code or test that expects to find the half-written block there needs updating.

Second, the token changes. The refusal can return a token for resuming on another model, and it replaces the fallback credit token, which is what a custom retry otherwise redeems to avoid paying for a second cache write. The refusal *can* return the resume token, so don't write the handler as if one is always present.